The "Native Video SDK Multi-Platform Delivery" use case, part of the partner-built Zoom plugin for Claude, lists six skills to chain together. They are `zoom-video-sdk`, `zoom-video-sdk-android`, `zoom-video-sdk-ios`, `zoom-video-sdk-macos`, `zoom-video-sdk-unity`, and `zoom-oauth`. Four of the six are named for a target platform: Android, iOS, macOS, and Unity. The other two, `zoom-video-sdk` and `zoom-oauth`, carry no platform in their names. The plugin is in Anthropic's knowledge-work-plugins repository on GitHub.